**`pollTimer`: the polling fallback example for the Zoom Video SDK Web command channel**

`pollTimer` is the interval in the server-side polling fallback shown in the Zoom plugin's command channel guide (Anthropic's knowledge-work-plugins repository), meant for custom messages that fail to arrive across SDK platforms. Created with `setInterval`, it fetches the sample endpoint `/api/status/${sessionName}` every 3000 ms. Once the JSON response has `data.ready` set, `clearInterval(pollTimer)` ends the polling and `handleData(data)` receives the result.

```javascript
const pollTimer = setInterval(async () => {
    const res = await fetch(`/api/status/${sessionName}`);
    const data = await res.json();
    if (data.ready) {
        clearInterval(pollTimer);
        handleData(data);
    }
}, 3000);
```